**Q: On Claude for Government Web my team worked from one shared project. How do I share a project the same way in Claude Desktop?**

You can't, because Claude Desktop connected to Claude for Government has no shared projects. You can still give the team what the shared project held by handling its two parts separately.

The project's instructions become a skill, which teaches Claude one task your way and can be reused. The project's reference files go into a shared folder. Follow your agency's policies for sharing data when you do both.

The person who created the project is the one who makes the skill. The docs page Replace shared projects has the preparation steps and the prompt to use.